**Q: Isn't Claude Academy's higher education collection just for professors? I'm on the team rolling Claude out at our college, and I assumed there was nothing in it for me.**

Your team is part of the intended audience. The Claude for higher education collection on Claude Academy is meant for four groups: faculty, students, researchers, and the teams bringing Claude to their institution. A rollout team belongs to that last group. Professors are only one of the four audiences, so you can also point students and researchers on your campus to the same collection. Its courses, guides, and workflows share one aim, which is building AI fluency across the campus.